**When I list tunnels with the Claude API, what order do they come back in? I want the one I created most recently.**

Newest first. The List Tunnels endpoint, `GET /v1/tunnels`, sorts its results by creation time, with `created_at` descending. The most recently created tunnel is therefore the first item in the `data` array of the first page, and older tunnels follow it.

Archived tunnels are left out unless you set `include_archived`, so by default that first item is the newest tunnel that is not archived. The endpoint belongs to the Tunnels API, a research preview that needs the `anthropic-beta: mcp-tunnels-2026-06-22` header and may change without a deprecation period.